Smart reports are built for an organization through model calls that Anthropic makes. Those calls aren't governed by Inference hooks, the Claude Enterprise feature that asks an organization's AI security server for an allow or deny verdict, and they aren't sent to its endpoint. What a user types or uploads when creating a report is governed.